`claude-opus-4-5-migration` is a retired Claude Code plugin from the deprecated `claude-code-plugins` marketplace. Most plugins from that marketplace can be left installed, but this one is an exception and should be removed. Run the uninstall command in your shell, with the marketplace name after the `@`:

```bash
claude plugin uninstall claude-opus-4-5-migration@claude-code-plugins
```